**Q: Anthropic's privacy docs are only about individual consumers, right? Nothing for cases where Anthropic handles data on a customer's behalf?**

No, the coverage is wider than that. Anthropic's Privacy Policy, Data Processing Addendum and Help Center articles together explain how Anthropic handles personal data in two situations. One is personal data that comes directly from consumers. The other is personal data that Anthropic handles when it acts as a processor for its customers, which is the role you are describing.

An individual consumer and a customer for which Anthropic serves as processor can both turn to this set of three resources to learn how Anthropic treats personal data.